A tabletop game narrator runs sessions lasting hours, so its developer keeps only the last twenty messages and shrinks old dice-roll results. On Claude Fable 5.2, long sessions now lose their earlier reasoning.

Claude Fable 5.2 has preserved thinking on the Claude API. A replayed `thinking` block is valid only when the messages before it match the conversation that produced it, so client code that shortens, summarizes, reorders or rewrites already-sent messages invalidates the blocks after the edit.

The review should cover sliding windows, keep-last-N, client-side summaries, "micro-compaction" of old tool results, media caps, and context-length recovery after an error. The developer should also note whether any turns are replayed verbatim after a summary, because that decides which fix applies. The API's own threshold compaction and context editing never count as edits, since the check compares the conversation as the client sent it.